**On AWS, but not on Bedrock**

Using Claude through AWS does not always mean Amazon Bedrock. Claude Platform on AWS is its own integration, and PHP code that targets it should not pick `Anthropic\Bedrock\Client` or `Anthropic\Bedrock\MantleClient`. It needs the soft dependency `aws/aws-sdk-php` in the project:

```bash
composer require "aws/aws-sdk-php"
```

The class to instantiate from the Anthropic PHP SDK is then `Anthropic\Aws\Client`, which is available in beta.